**Building an application that has to understand pictures**

Some applications take visual input rather than plain text: a document to be analyzed, a photo of objects to be counted, two pictures to be compared, or a property image to be assessed automatically. For work like this, the images can go directly into the conversation alongside a written request, and Claude responds to what it sees. The feature that makes this possible is Claude's vision, which is available when calling Claude through Amazon Bedrock and is covered in the Claude Academy course "Claude with Amazon Bedrock".